An intern at a vending machine operator has pasted a Claude request into `QuickStart.java` to draft restocking notes, but the import lines got lost, and half the office builds with Gradle while the rest uses Maven. The Anthropic Java SDK quickstart draws on two packages. The client, `AnthropicOkHttpClient`, comes from `com.anthropic.client.okhttp`. The request and response types `Message`, `MessageCreateParams` and `Model` come from `com.anthropic.models.messages`.

```java
import com.anthropic.client.okhttp.AnthropicOkHttpClient;
import com.anthropic.models.messages.Message;
import com.anthropic.models.messages.MessageCreateParams;
import com.anthropic.models.messages.Model;
```

Launching depends on the build tool. In the Gradle project, `build.gradle.kts` already sets `mainClass = "QuickStart"`, and the command is short:

```bash
gradle run
```

Maven is told the main class on the command line:

```bash
mvn compile exec:java -Dexec.mainClass=QuickStart
```

Either way the project needs JDK 25 or later, with Gradle or Maven on the `PATH`.